The "interviews" pattern in "A field guide to Claude Fable 5" (claude.com, July 6, 2026) has Claude question the user about unknowns or ambiguities that remain after brainstorming. Unknowns are gaps between what Claude has been given and the real constraints of the work. The author advises supplying context about the problem so that it guides Claude's questions. The example prompt is: "Interview me one question at a time about anything ambiguous, prioritize questions where my answer would change the architecture."